Analysts at an insurance firm keep messaging the IT help desk to ask how much of their Claude allowance is left. The administrator has been looking up each person by hand and wants people to see the answer on their own screens.

Claude Desktop on third-party (3P) can show this when its self-hosted LLM gateway, the server that relays the app's model requests, implements `GET /api/oauth/usage`. The endpoint is optional. When the gateway has it, users see their own limits in the app and get a notice when they are near one.

There is one exception to check first: the endpoint isn't used with a static API key. If the firm's devices authenticate to the gateway with a static key, adding `GET /api/oauth/usage` won't give the analysts this view.